**Cancel** appears on every screen of the Linked billing approval page, where a customer links their Claude organization to a developer's app in this Claude API beta. Clicking it means no connection is made. The app learns of it when the browser comes back, through the `access_denied` error. That error is not unique to cancellation, as other causes produce it too.